**Archived MCP extensions and repositories**

An archived extension in the Model Context Protocol keeps its name, its identifier and its history under SEP-3392 (created 2026-09-25). A notice at the top says why it was archived. Repositories follow their own rule: because an `ext-<area>` repository may group several extensions, the Core Maintainers archive a repository when every extension in it is archived. An `experimental-ext-<name>` repository, where everything is Experimental, is archived as a whole.